**Checking keys and buckets for Claude on Google Cloud's Agent Platform**

The encryption keys and storage buckets that a Google Cloud project has for Claude on Google Cloud's Agent Platform can be read in one Claude API call, which also reports each region's status. The caller puts the project number into the path and sends `GET` to `/v1/organizations/providers/google/projects/{project_number}/data_controls`. The Claude API beta reference lists this operation as Get Google-Managed Project Data Controls.